# Code Review: Restoring Saved Claude API Parameters in Go

A pull request restores a saved request (`reqJSON`) and a saved tool definition (`toolJSON`) using the Anthropic Go SDK. It imports `github.com/anthropics/anthropic-sdk-go/v2/packages/param`, whose `param.SetJSON` function (SDK v1.20.0 or later) attaches raw JSON to a parameter value.

```go
var params anthropic.MessageNewParams
if err := params.UnmarshalJSON(reqJSON); err != nil {
	panic(err)
}
param.SetJSON(reqJSON, &params)
params.MaxTokens = 2048

var tool anthropic.ToolUnionParam
if err := tool.UnmarshalJSON(toolJSON); err != nil {
	panic(err)
}
param.SetJSON(toolJSON, &tool)
```

**Approved: the first two calls.** For `MessageNewParams`, this pair is the lossless way to rebuild parameters from JSON that came from a database, middleware or an earlier request. `UnmarshalJSON` makes the fields readable, and `param.SetJSON` keeps the raw bytes.

**Change requested: the `MaxTokens` assignment.** Once raw JSON is attached to a `MessageNewParams`, that JSON replaces the struct's body fields on the wire, including any field modified later. The request will carry whatever `reqJSON` holds, so setting 2048 on the struct has no effect on what is sent.

**Change requested: the tool.** `ToolUnionParam` is a union, meaning a struct with one `Of`-prefixed field for each variant, such as `OfBashTool20250124`. Only a single variant field can be non-zero, and it is the one that gets serialized. If `UnmarshalJSON` populates a variant, the SDK sends that variant and the attached JSON is not used. Drop the unmarshal step:

```go
var tool anthropic.ToolUnionParam
param.SetJSON(toolJSON, &tool)
```

The same correction applies if this code later restores a single `MessageParam`.